**Worked example: a vague gift request in Tidio's Product Recommendation Engine**

Tidio's Product Recommendation Engine uses Claude to analyze vague requests, search thousands of products and make personalized recommendations. In Anthropic's customer story, Tidio CTO Marcin Gwizdała illustrated it with a single shopper.

**The setting.** A website sells thousands of RC toys.

**The request.** A visitor writes, "I'm looking for something for my eight-year-old niece." The message gives the recipient's age and little else, and it names no product.

**The steps.** With just those details, Gwizdała said, Claude can do the following:

1. Understand the request.
2. Search the products.
3. Verify age-appropriateness.
4. Recommend matches.

**The time taken.** He put the whole sequence at six to nine seconds. The story does not say which Claude model version this describes.

**A reported outcome.** One Tidio customer, Belasante, generated over $60,000 in additional revenue using this capability.

Product recommendation is one part of what Tidio does with Claude. The company's Claude-powered AI agent, Lyro, handles customer inquiries, and Anthropic's story says it lets e-commerce businesses resolve up to 90% of them automatically. Tidio attaches a risk-free guarantee to its automation: customers whose automation rate is below 50% pay nothing. That guarantee is stated in terms of the automation rate, while the Belasante figure is a revenue result reported for one customer.